**Briefing: how the inventory-planner skill weighs stockouts against tied-up cash**

Anthropic's inventory-planner skill, in the small-business plugin of the anthropics/knowledge-work-plugins repository, is built to warn early about running out while keeping order sizes restrained.

**Two rates on purpose.** Stockout dates use `stockout_velocity`, the higher of the 7-day and 28-day daily sales rates, while reorder quantities use `sizing_velocity`, the 28-day rate. The skill reasons that an early warning costs a little carrying cost and a late one loses the sale and sometimes the customer, but that buying 60 days of stock on a one-week spike buries cash.

**Distorted demand.** Claude is told to identify and report any bulk or wholesale order well outside the normal size, giving figures with and without it. Returns are netted from the period of the sale, not of the return. Discount periods are marked because they are not a baseline; if no promotion data is available and the owner mentions a sale, Claude is to ask.

**A capped buffer.** Days of cover, the time that on-hand and on-order stock will last, is compared with lead time plus a safety margin:

```
buffer = min(30, max(7, lead_time_days ÷ 2))
```

The cap matters on slow imports, where a 120-day lead time would otherwise give a 60-day buffer. Beyond 30 days, the skill holds, the answer is ordering more often, not ordering more.

**Five statuses.** Cover short of the lead time is "Too late": an order placed now shortens the gap without closing it. Cover short of lead time plus buffer is "Order now". Under 45 days is "Order soon", for the next cycle. From 45 to 120 days is "Fine" and needs no action. Above 120 days is "Overstock", which is not a reorder and points to the slow-mover list.